**The Tech Coalition's Pathways program**

Pathways is a free program from the Tech Coalition, an industry alliance focused on preventing online child sexual exploitation and abuse. Anthropic is a Tech Coalition member. Designed for startups and small to mid-sized platforms, Pathways provides:

- templates for building a child safety program;
- guidance on detecting child sexual abuse material (CSAM) and reporting to the National Center for Missing & Exploited Children (NCMEC);
- help evaluating and accessing detection options;
- insight into global regulatory requirements;
- support on emerging risks such as financial sextortion and AI-generated harms.

Developers on Anthropic's API can contact the Tech Coalition team for an initial consultation.